Mention-only mode for Claude Tag in a Slack group DM doesn't silence Claude fully. Claude keeps answering mentions, and it keeps reading replies in any thread that started with an `@Claude` mention. The mode can be reversed by mentioning Claude and asking:

```text
@Claude go back to replying here without a mention.
```

Claude responds with a new card, and selecting **Confirm** on that card restores replies without a mention.